**The `.claude/skills/steward/SKILL.md` file**

`.claude/skills/steward/SKILL.md` is a repository file that PR Steward reads as instructions. The watch in Claude Code reads it the same way; a watch is the ongoing work on a pull request that `/ship` or `/steward` starts. Leave the file as it is. It doesn't cause the messages about a custom `/ship` or `/steward` failing to load. If such a message names a custom `/steward`, search for another skill or command with that name.